**How a brand value is recorded for Claude**

To tell Claude that `#0b5fff` is the color for main buttons, a design system in Claude Desktop on third-party (3P) 5.11492.0 or later records a token with a name, a value, and a usage note:

```json
{ "name": "brand", "value": "#0b5fff", "usage": "Main buttons." }
```

Color tokens like this one sit under `color`, next to `themes`. Gaps and corner radius use the same shape under `spacing` and `radius`. Typography sits under `type`, which lists `fonts`, `families`, and `groups` of `styles`. All four sections, together with `"version": 1`, make up the file `tokens.json`.